**Redirect URI for brokered sign-in on Windows, Claude Desktop on 3P?**

Register this pattern:

```
ms-appx-web://Microsoft.AAD.BrokerPlugin/APPLICATION_CLIENT_ID
```

Swap `APPLICATION_CLIENT_ID` for the Application (client) ID of that same registration. The URI belongs in the Entra ID app registration that the Claude Desktop feature signs in against: open **Authentication** and add it under the **Mobile and desktop applications** platform. It supports sign-in through Web Account Manager (WAM), the identity broker on Windows. Each platform you deploy to needs its own broker redirect URI, so a fleet that also includes Macs needs the macOS one added as well. The registration must also have **Allow public client flows** set to **Yes**.